A staff trainer at an engineering consultancy wants to assemble her own learning path for new consultants, include some material from outside the platform, and later see who has enrolled.

The DataCamp plugin for Claude lists six tools for custom tracks:

```
create_custom_track
edit_custom_track
archive_custom_track
get_custom_track
get_custom_track_enrollees
create_custom_track_external_resource
```

Going by their names, `create_custom_track` matches starting her path and `edit_custom_track` matches changing it afterward. The outside material lines up with `create_custom_track_external_resource`. Her question about who signed up corresponds to `get_custom_track_enrollees`, while `get_custom_track` is the lookup for a track itself. When a path is retired, the list includes `archive_custom_track`. These tools appear on the plugin's Claude marketplace page at claude.com/marketplace/plugins/datacamp.